Priya runs a work-tracking MCP server on six instances behind a load balancer. Some tool calls need two or three questions answered in turn, so she keeps half-finished calls in a shared cache that she would like to retire.

The Model Context Protocol proposal SEP-2322 (Multi Round-Trip Requests, created 2026-02-03, status Final) describes a way to do that. Its `requestState` field lets client and server make multiple round trips on the same logical request while the server stores nothing on its side. The server returns an incomplete result that carries its progress in `requestState`, and the client sends that value back when it retries.

The proposal names two main use cases: rolling upgrades, where a retry reaches a newer server version, and load shedding, where a busy instance hands off work. SEP-2322 records the design as accepted; the current MCP specification holds the authoritative requirements.